# Refactoring note: moving skill files from `content` to `source`

In the Anthropic Terraform provider (beta), `anthropic_skill` publishes a folder of files as a skill. Each `file` block sets `path` and exactly one of `content` (text written in the configuration) or `source` (the path of a file on disk). This note explains what switching between them does to Terraform state.

Before the change, the file's text is part of the configuration:

```hcl
file {
  path    = "my-skill/SKILL.md"
  content = var.skill_text
}
```

Terraform writes configured values to state in plain text, so the whole text is stored there. Plan output repeats it, and so does any pull-request comment or CI log that carries the plan.

After the change, the block points at a file:

```hcl
file {
  path   = "my-skill/SKILL.md"
  source = "skills/my-skill/SKILL.md"
}
```

For a file given as `source`, state records only its hash.

**An alternative that falls short.** Marking `var.skill_text` as sensitive would remove the text from plan output, but Terraform would go on storing it in state. Sensitive values and write-only arguments aren't interchangeable: only a write-only argument, such as a vault credential's secret, keeps a supplied value out of state and plans alike.

**What the refactor leaves untouched.** Other Managed Agents values remain readable to anyone with access to the state: agent system prompts, custom tool schemas and memory content. Skill files that still use `content` stay readable too, so check every `file` block if the aim is to take all of the skill's text out of state.